A state archive, a private college, a public university and a government-owned research lab all use the same vendor's Claude-based transcription tool. One contract developer is preparing checklists for their applications to Anthropic and notices that a company-style list doesn't fit most of them.

The Verification Portal application from a vendor's link, for zero data retention or Enterprise Frontier Safeguards (EFS, in beta), varies by type:

| Type | Adds | Can skip |
| --- | --- | --- |
| Public body | Government web page that names it | Finance figure, majority owner, registration details |
| Private university | Accreditation ID | Registration number |
| Public university | Accreditation ID and government web page that names it | Finance figure, majority owner, registration number |

The lab is the exception. A separate legal entity, or a government-owned or controlled lab, enterprise or fund, still gives its registration details.